**Knowing when a helper begins and finishes its work**

Priya maintains a data warehouse. Whenever Claude hands part of a job to a helper, she wants a script to run as the helper begins and another to run as it finishes. So far she has watched the terminal and launched both by hand.

Claude Code can run them for her. The helpers are subagents, specialized assistants that work in their own context window, and hooks are commands that run on an event. In `settings.json` she can configure hooks that respond to two subagent lifecycle events in the main session:

- `SubagentStart` fires when a subagent begins execution.
- `SubagentStop` fires when a subagent completes.

Each event accepts a matcher, which is compared with the agent type name, so a hook can target particular agents. The `web-fetch` subagent is an exception to how these hooks work, so Priya shouldn't assume that they treat it like the others.